**The `read:compliance_review_cases` scope**

`read:compliance_review_cases` is a scope for an Admin API key. An Admin API key that has this scope can call List Review Notices (`GET /v1/compliance/review/notices`), the endpoint in the Claude API's beta Compliance API that lists Anthropic's notices to the organizations the key can reach. The scope name refers to cases, and it is also the one that lets a key list notices. A notice is still returned only if the key can read every case in the notice's `case_ids`.